**Q: `httpx-aiohttp` is in my requirements from the `anthropic` 0.x days. Keep it on 1.x?**

Drop it. Removing `httpx-aiohttp` is part of upgrading to the `anthropic` Python SDK 1.x, the release in which the SDK's HTTP layer moved from `httpx` to its maintained fork `httpx2`. Take it out of your dependency manifest, regenerate the lockfile along with the `anthropic` bump, and remove it from existing environments:

```
pip uninstall httpx-aiohttp
```

If you are preparing the upgrade for a teammate and can't touch their environment, give them that uninstall command together with the install or lock command so they can finish the job.